How long a docstring should be depends on the function, according to the contributing rules for Anthropic's computer use quickstart. One concise line suits a simple function. A complex one calls for a brief description and any important notes about behavior, plus its parameters and return value where those are not obvious. Every public class and method must have a docstring, new features and changes get documented, and `README.md` stays current. The Computer Use Demo sets these expectations in its `CONTRIBUTING.md` within `anthropics/claude-quickstarts`.